Estate agents rely on an assistant that works through several steps to assemble a neighbourhood market briefing. Now and then a run ends with the briefing incomplete, and the developer's loop files it under "failed" because the response neither finished normally nor asked for a tool. The logs show `pause_turn`.

That string is one of the values of `stop_reason`, the Claude API response field that says why the model stopped generating. `pause_turn` appears in agentic flows, and it means the model paused and can be resumed. It is separate from `end_turn`, where Claude finished naturally, and from `refusal`, where Claude refused for safety reasons. The briefing should therefore be resumed, not marked as failed or shown as complete.

In TypeScript, the loop gets its own branch for the case:

```typescript
if (response.stop_reason === "pause_turn") {
  // paused, not finished: resume this run
}
```